**How to replicate an MCP tunnel across several VMs with Docker Compose**

MCP tunnels on Claude Platform (research preview) can run as a Docker Compose stack of two main containers: cloudflared, which uses the tunnel token to connect, and the MCP proxy, which routes requests to your upstream MCP servers. Once one host works, you can add more hosts for availability.

1. Copy the whole `mcp-tunnel/` directory to each additional host. You don't need new credentials per machine, because one tunnel token and one set of certificates serve all replicas.

2. Set `TUNNEL_TOKEN` on that host. Where the value comes from depends on how you installed. If the setup component authenticated through Workload Identity Federation (the programmatic-access flow), read the token from the data directory:

```bash
export TUNNEL_TOKEN=$(sudo cat data/tunnel-token)
```

If you provisioned manually, use the token that you copied from the Claude Console:

```bash
export TUNNEL_TOKEN='eyJ...'
```

3. Start the stack:

```bash
docker compose up -d
```

4. Verify end to end. The check is a call to one of your upstream MCP servers made from Anthropic's side. When the sample MCP server sits behind the `echo` route, the URL to call is `https://echo.<your-tunnel-domain>/mcp`.

Remember step 2 whenever you come back to a host. The compose file takes `TUNNEL_TOKEN` from the host environment and defines no fallback value, so you must run the export again each time you open a new shell and after the machine reboots.